The ip-legal `/clearance` skill in Anthropic's claude-for-legal repository has a fallback for when no search connector is available. Claude writes a fixed statement beginning "No database search was run." It lists what was not hit (TESS, Solve Intelligence, Descrybe, CourtListener, state registries, Madrid/WIPO, common law / unregistered-mark sources) and says a knockout or full search is required before any conclusion about availability. Results inferred from model knowledge must not be presented as search findings. Claude then continues with intrinsic-bar analysis and confusion factors against marks the user identified or that came up in the conversation.